**A variable that silences Claude Code's terminal status reporting**

Suppose a terminal implements the OSC 7501 Program Status Protocol, which displays whether a Claude Code session is working, waiting, or done, but it shows nothing for your session. One cause to rule out is a variable that makes Claude Code skip both the support check and the status report. That variable is `CLAUDE_CODE_DISABLE_TERMINAL_TITLE`, and it has this effect at the value `1`. The remedy is to unset it. Other possible causes include an older Claude Code version, tmux, and background sessions.